**A teammate told me the Claude Code Setup plugin also suggests shortcut-style commands, the kind that start with a slash, like one for reviewing pull requests. Is she right?**

She is. Slash Commands is one of the five recommendation categories in the Claude Code Setup plugin, and it covers quick workflows. The plugin's README gives three examples:

```
/test
/pr-review
/explain
```

These illustrate what the category can contain. After Claude scans your codebase with the plugin's skill, it recommends the top 1-2 automations in this category, alongside picks for MCP servers, skills, hooks and subagents. Because the skill is read-only, it recommends slash commands without modifying any files. The plugin is in `plugins/claude-code-setup` in anthropics/claude-plugins-official.